**Q: Our Linux dev box has several accounts on it. I assumed the MCP Inspector's mcpdo files were world-readable, like plenty of dotfiles. Should I chmod them myself?**

There is no need in Inspector v2. The directory used by `mcpdod`, mcpdo's background daemon, has mode `0700`. On Unix it is created that way, or tightened if it already exists, and it must be a real directory owned by you, not a symlink. Each file the daemon writes there has mode `0600`: `mcpdod.sock`, `mcpdod.lock`, `mcpdod.token` and `mcpdod.log`.

Those modes keep other non-root accounts away from the socket and the token. They do not stop root, and they do not stop any process running as your own user. For a hard boundary against such processes, use a separate user account or a container.